# Comparing a 400 and a 529 on a fallback credit retry, in billing terms

Two error codes can come back when an application redeems a fallback credit token on Claude Platform, and they lead to different bills. Fallback credit is the beta feature (header `fallback-credit-2026-07-01`) that prices a retry of a refused request on another model at cache read rates, provided the retry includes the refusal's token. Those rates vary from model to model. The benefit is that the conversation does not have to be paid into the cache twice.

**No error.** This is the common outcome: most retries redeem the token at the first attempt.

**A 529 stating that redemption is temporarily unavailable.** The token is kept, and the SDK retries the request. Application code should not respond by moving to a simpler request, and dropping the token here would throw away a credit that is still held.

**A 400.** The API has rejected this retry; the Python SDK raises `anthropic.BadRequestError`. This is the only error that should trigger a step down. The application sends something simpler so that the user still receives a reply: after a rejected continuation of the partial response, the original request with the token; after that, the original request with no token.

**The price of the final step.** Once the token is left off, the credit is given up and the request is charged at the normal price. That step is also conditional: skip it when server tools have already run, because a tokenless retry would run them a second time.